**`thread_not_found` needs a handler on every late result**

`thread_not_found` is a 404 error code that a continue request on a Claude Messages API message thread can return when it sends an async tool result. Handle it every time you send a late result (one for an earlier async call), including on a thread used a moment ago. Some threads accept no late results, and this error is the only indication. Keep your own copy of the conversation so that you can recover with a new create request that replays it and includes the result.